**Q: On `claude_github_integration_created` events, `organization_name` is our Claude org's name, right? It doesn't match, and sometimes it's empty.**

It refers to GitHub. In the Compliance API feed (`GET /v1/compliance/activities`), `organization_name` on `claude_github_integration_created` is the name of the GitHub organization that the integration is connected to, and `repository_name` is the name of the connected GitHub repository. On `claude_github_integration_deleted`, recorded when an integration is disabled, the same two fields name the GitHub organization and repository that it was connected to. Both values are given only when known, which is why you sometimes find them null or absent. The `organization_id` and `organization_uuid` fields on the activity are separate from these GitHub names.